**From an agent's job to its color**

A Claude Code plugin agent that does critical or security work gets `red` under the guidelines of Anthropic's agent-development skill in the plugin-dev toolkit. One that handles caution or validation gets `yellow`, and one built for creative or generation tasks gets `magenta`. Success-oriented tasks map to `green`, while analysis and review map to either `blue` or `cyan`. The chosen value goes in the `color` frontmatter field that identifies the agent in the UI; for a security agent it reads:

```yaml
color: red
```